**Glossary: image sizing terms for Claude API vision work**

**Visual token.** The unit in which Claude measures an image. The count is `ceil(width / 28) * ceil(height / 28)`, so a 560x280 image costs 20 × 10 = 200.

**Long edge.** The larger of an image's width and height. Each model caps it.

**High-resolution tier.** The limits for Claude 4.7 and later models: at most 2576 px on the long edge and 4784 visual tokens.

**Standard tier.** The limits for all other Claude models: at most 1568 px on the long edge and 1568 visual tokens.

**Resized size.** The dimensions Claude reduces an image to when it breaks either limit of the model's tier. It is the largest size that preserves the aspect ratio and meets both caps. An image inside both caps keeps its own dimensions.

**Half-to-even rounding.** The rule the API follows when a computed dimension lands exactly on a half: it goes to the even neighbor, so 500.5 becomes 500 and 501.5 becomes 502. Python's `round()` behaves this way. A resize calculation rewritten in another language has to reproduce it.

**Padding.** Extra pixels Claude adds along the bottom and right of every image to bring each side up to a multiple of 28. Padding leaves the origin where it was. Coordinate math uses the resized size from before padding, and applications should not pad images themselves.

**Returned coordinate.** A bounding box corner, click point or UI element position in Claude's answer. It counts pixels from the top-left corner of the image Claude processed. It lines up directly with the submitted file only if no downscaling took place; otherwise it needs converting back.